"We never turned on thinking, so why is this a 400?" asks the developer of a grant-writing assistant. When a user corrects a budget figure, the code silently fixes the number in the user's first message and lets the loop continue. The next request is rejected.

The assistant runs on the SDK's tool runner (beta), which manages the cycle of tool calls and results. On models with preserved thinking, editing the system prompt, the tools, or an earlier message invalidates the thinking blocks that come after the edit. The following request can then get a 400 error, whether or not the application asked for thinking.

The fix is to leave sent content alone. Depending on the SDK, the correction can be appended as a new message. On models that support mid-conversation system messages, new instructions go in a system message after the turn's tool results. Shortening the history is done with compaction.